Being able to pursue the most impactful questions as a field evolves is the benefit of fixing only the biological system and leaving questions and methods open. Deep system expertise and a large set of available tools are what make the arrangement work in the case given by the Parameter Fixation Strategy skill in Anthropic's bio-research plugin: a neurobiologist whose one fixed parameter is the *Drosophila* nervous system, offered as the skill's well-constrained project.